Freezing a worker at whatever version is newest on the day its coordinator is saved needs no version number in Claude Managed Agents (beta). List it as `{type: "agent", id}` and omit `version`. When a particular revision is required, name it, as in `{"type": "agent", "id": test_writer.id, "version": 4}` in Python. To simply reference the stored agent's latest version, write its ID as a string, such as `"agent_abc123"`. These are the two agent-reference variants and the string shorthand of `subagents.predefined_agents`, the roster in a `multiagent_20261001` block.